For an interactive feature where users wait on each reply, speed relative to other Claude models matters. Claude Fable 5.2 and Claude Opus 5.6 are both Moderate on that comparative scale, one step behind Claude Sonnet 5.6 at Fast. Actual timing still shifts with prompt length, output length, and thinking effort, and the labels only rank models within the current lineup. The top label, Fastest, goes to Claude Haiku 5.5.